The MCP connector is the Claude Managed Agents (beta) feature that connects agents to Model Context Protocol (MCP) servers for access to external tools, data sources and services. It can be turned off by an organization admin through a setting in the Claude Console. That Console setting has a platform limit: it is not available on Amazon Bedrock.